Disabling, re-enabling and deleting a Claude Developer API key each leave a distinct trace in the Admin API. Disable one and its `status` reads `"inactive"`. Turn it back on and the value becomes `"active"`. Deletion is permanent, yet the key doesn't vanish from List API Keys, where it remains with the status `"archived"`. A key's presence in that list therefore doesn't show that it is usable.